# Upgrade Notes: Changed Behavior in Claude Code 2.1.20 Through 2.1.31

Someone moving across these versions of Claude Code, Anthropic's agentic coding tool, meets several behaviors that differ from earlier releases.

1. **Permissions and backups (2.1.20).** Background agents ask for tool permissions before they launch. Rules written like `Bash(*)` are accepted and mean the same as `Bash`. Config backups carry timestamps and rotate, retaining the 5 most recent as a guard against data loss.

2. **Commands and tasks (2.1.20).** The `/copy` command became available to all users. Tasks can be deleted through the `TaskUpdate` tool. When configured via MCP tools, the `/commit-push-pr` skill automatically posts pull request URLs to Slack channels.

3. **Python in VS Code (2.1.21).** The Python virtual environment is activated automatically, ensuring that `python` and `pip` use the correct interpreter. The `claudeCode.usePythonEnvironment` setting configures this.

4. **Tool choice (2.1.21 and 2.1.31).** The first release improved Claude to prefer Read, Edit and Write over cat, sed and awk. The second revised the system prompts to point more clearly to Read, Edit, Glob and Grep in place of `cat`, `sed`, `grep` and `find`, cutting unnecessary bash commands.

5. **PDFs (2.1.30).** An `@` mention of a PDF with more than 10 pages returns a lightweight reference and no longer inlines the file into context. The Read tool's new `pages` parameter reads a chosen range, as in `pages: "1-5"`.

6. **Resuming (2.1.30).** Memory usage for `--resume` fell, by 68% for users with many sessions, after lightweight stat-based loading and progressive enrichment replaced the session index.